**In Claude for Government, what exactly is an "organization"? Does each one need its own sign-in setup?**

No, sign-in is shared. An organization in Claude for Government is a workspace that contains four things: a set of users, a set of seats, its own spend caps, and its own product settings. Those are what differ from one organization to the next, so two groups in the same agency can have different seats, caps and settings by living in separate organizations.

Sign-in and provisioning work at the tenant level. Every organization in the tenant uses the same sign-in and provisioning setup, so adding an organization doesn't mean configuring identity again from scratch.